A volunteer who runs a storm-spotter group wrote a small assistant tool that looks up weather warnings, and it keeps receiving values like "California" when her lookup needs a two-letter code. She has been adding length checks by hand inside the method.

With the Ruby MCP SDK (the `mcp` gem, 1.6.0 or higher, on Ruby 3.4 or higher), the rule belongs in the tool's `input_schema`, the declaration of the arguments a tool accepts. The `get_alerts` tool in the Model Context Protocol weather tutorial declares one required string:

```ruby
input_schema(
  properties: {
    state: {
      type: "string",
      minLength: 2,
      maxLength: 2,
      description: "Two-letter US state code (e.g. CA, NY)"
    }
  },
  required: ["state"]
)
```

Clients see these constraints as part of the schema, and the SDK rejects a call that breaks them before her code runs. "California" is longer than two characters, so it never reaches the lookup.